**Q: I run an MCP gateway that starts one upstream server for each session. I expected the move to sessionless MCP to be a quick find-and-replace. Is it?**

It isn't. SEP-2567 (created 2026-03-11), which removes sessions and the `Mcp-Session-Id` header from the Model Context Protocol, identifies gateways that spawn one upstream per session as the hardest-hit category. They need a designed replacement rather than a mechanical edit. Gateways that route by `Mcp-Session-Id` lose their routing key once the header is gone. The pattern is uncommon: in the automated survey that the proposal cites, a random sample of 1000 open source MCP server repos classified by per-repo LLM analysis, 0.7% used the session ID for proxy or gateway sticky routing.